item's listing in the Claude marketplace includes tools for saved views and tools for lists, two of the kinds of CRM (customer relationship management) data that item connects to Claude. For saved views there are two tools, `list_views` and `execute_view`. For lists there are five: `list_lists`, `get_list`, `create_list`, `add_to_list`, and `remove_from_list`.